**I'd like to try the Sent connector by sending a few messages from Claude. I assume they go to some kind of test inbox rather than to actual phones, right?**

No. The Sent listing in the Claude marketplace states plainly that messages go to real recipients. Through the connector, Claude sends template messages to one recipient or to many. You can pick the channel yourself from SMS, WhatsApp and RCS, or let Sent's smart routing choose it. A send does not have to go out immediately, since it can be scheduled up to 30 days ahead. One safeguard is built in: recipients who have opted out are blocked automatically.